**How to assemble the science teacher plan in `k12-lesson-differentiation`**

Anthropic's `k12-lesson-differentiation` skill produces one integrated, teacher-facing lesson plan for a tiered science lesson. Its science reference identifies the document as `id: teacher_plan` and gives Claude these directions for building it.

1. **Copy the phase structure.** Organize the plan by phase and reproduce the phases of the lesson being adapted, for example Launch Phenomenon → Investigation → Sensemaking Discussion → Explanation Task → Synthesis → Exit Ticket. Do not invent phases that the original lesson lacks.

2. **Map the outline to `sections`.** The reference's outline sets content and order. Every `##` heading becomes one section, and the body beneath it becomes that section's blocks.

3. **Pick block types.** Use `from_shared` blocks for the Performance Expectation (PE), the misconceptions and the exit ticket. Use `phase_header` blocks for phases. Use `labeled` blocks for the outline's bold fields.

4. **Add a flag when the gap is wide.** If the inferred gap for below-level students exceeds one within-band conceptual step, note in the Next Steps block that Tier 2/3 support may be needed beyond lesson-level differentiation.

5. **Check the length.** The cap is 5 pages, which in practice is about 2,000 words rendered.

6. **Cut in the right order.** Tighten phase and tier prose before touching the closers, which are Why this works and Next Steps. Look at the Worksheet tasks line, since the most common overrun is one that restates worksheet content instead of naming it. "Why this works (1)" and "Why this works (2)" are required and cannot be dropped to meet the budget.